A server engineer is told that a colleague's game, built in Unity, will gain live video rooms next sprint. He wonders whether his side has anything to deliver and, if so, at what moment the game will call on it.

His side is involved at the very start. In the Unity lifecycle workflow of the Zoom plugin's Video SDK skill (partner-built, in the anthropics/knowledge-work-plugins repository), the operational sequence opens with "Request token from backend." The Unity app obtains that token before it initializes the SDK wrapper, the layer through which it uses the Zoom Video SDK, and before it joins any session.

The flowchart in the same document agrees, with the token stage pointing to wrapper initialization:

```mermaid
flowchart TD
  A[Get token from backend] --> B[Initialize Unity wrapper]
```

Every later stage, from binding events to disposal, follows the request that his backend answers.